Rewriting requests, signing them or decoding responses for a single platform has a designated home in the Anthropic SDK for Ruby. A change that performs such work from anywhere other than the relevant client's `provider_middleware` gets an Important report in code review. The rule is one of those listed under "This repository's own rules" in the anthropics/anthropic-sdk-ruby REVIEW.md.